# Following one Java request from builder to Claude API

This trace follows a request from a service on the Anthropic Java SDK v3 (API version `2026-10-21`) through a gateway that checks a token, then to the Claude API, which checks an API key.

**Stop 1: the old builder.** Under Java SDK v2 the service set both credentials, and both were sent.

```java
AnthropicClient client = AnthropicOkHttpClient.builder()
    .apiKey(apiKey)
    .authToken(authToken)
    .build();
```

With v3 the trip ends here. `build()` throws an `IllegalStateException` that names the two settings. No more than one of `apiKey`, `authToken` and `configurationProvider` may be set, a limit shared by the `AnthropicOkHttpClient`, `AnthropicOkHttpClientAsync` and `AnthropicBackend` builders; a `null` or an empty `Optional` isn't counted. A service with no gateway would drop one call, for example keeping only `.apiKey(apiKey)`. This service needs both values on the wire, so it needs a different change.

**Stop 2: the new builder.** The two headers are set directly.

```java
AnthropicClient client = AnthropicOkHttpClient.builder()
    .putHeader("Authorization", "Bearer " + gatewayToken)
    .putHeader("X-Api-Key", apiKey)
    .build();
```

**Stop 3: the gateway.** It sees its token in `Authorization` and the key in `X-Api-Key`. Before passing the request on, it must remove `Authorization`.

**Stop 4: the Claude API.** Only the key is left, which matches the API's expectation of one credential per request.

Sibling services in C# or Go face the same break at stop 1: C# v12 and Go v1 clients sent both values, while C# v13 and Go v2 clients hold only one.